**Telling whose spend a row describes**

Priya maintains an internal script at an architecture firm that labels each line of Claude spend with a person. She needs to know where the person's identity sits in the response and which kinds of entry her parser must handle.

Her firm is on Claude Enterprise and calls the legacy per-user cost report, `GET /v1/organizations/analytics/user_cost_report`, with a `read:analytics` key. Every row there carries an `actor` object: the user to whom the row's cost is attributed. Its `type` is always `"user_actor"`, so the parser has a single shape to cover. The object has four other fields:

- `user_id`, the tagged user ID
- `email_address`, a string or null
- `name`, a string or null
- `deleted`, a boolean

Because the email and name can be null, Priya keys her records on `user_id`. For new integrations, `GET /v1/organizations/analytics/cost` is the endpoint to use.